**Q: For a precedent transactions analysis, a withdrawn bid is fine to include since it still shows a price, isn't it?**

No. The initiating-coverage skill's valuation reference, in Anthropic's anthropics/financial-services repository, says to use deals that were announced and closed and to avoid withdrawn ones.

Its other selection criteria for this method, which values a company by prices paid in similar M&A deals, are the same or a similar industry, similar business characteristics, and similar size, defined as within 0.5x to 2x the target's size. Recent transactions are wanted, with the last 3-5 years preferred. The typical universe has a minimum of 5-10 transactions, and more recent deals are weighted higher.